**Can a Claude Managed Agents agent compile Rust out of the box, and what other compilers and build tools are there?**

It can. Cloud sandboxes in Claude Managed Agents (beta) carry Rust's stable toolchain (rustup) together with Cargo. The other compiled languages are set up as follows:

- **Go:** version 1.27, with Go modules
- **Java:** OpenJDK 21, with both Maven and Gradle
- **C/C++:** GCC 13 and Clang, with make, CMake and Ninja

For C and C++ that means two compilers and three build tools to choose from. Everything here is pre-installed in `cloud` environments, so the agent can start a build without installing a toolchain. On a self-hosted sandbox, the available toolchains are whichever ones your worker supplies.